# Vaults in the Managed Agents beta

In the Claude API's Managed Agents beta, a vault is the object that stores credentials for agents to use during their sessions. A vault comes into existence through the Create a Vault endpoint: a `POST` request to `/v1/vaults`. The endpoint answers with a `BetaManagedAgentsVault` object that describes the new vault.

That object has seven fields:

- `type` always holds the string `"vault"`.
- `id` is the vault's unique identifier. Vault IDs begin with the prefix `vlt_`, as in `vlt_011CZkZDLs7fYzm1hXNPeRjv`.
- `display_name` is the human-readable name of the vault.
- `metadata` is the map of string key-value pairs attached to the vault.
- `created_at` and `updated_at` are timestamps in RFC 3339 format, such as `2026-03-15T10:00:00Z`.
- `archived_at` is the date-time at which the vault was archived, or null.

Of the three time fields, only `archived_at` can be null. A null value means that the vault has not been archived, and this is what the response for a freshly created vault shows. A date-time in that field records when the archiving happened.

A successful (200) response looks like this:

```json
{
  "id": "vlt_011CZkZDLs7fYzm1hXNPeRjv",
  "archived_at": null,
  "created_at": "2026-03-15T10:00:00Z",
  "display_name": "Example vault",
  "metadata": {
    "environment": "production"
  },
  "type": "vault",
  "updated_at": "2026-03-15T10:00:00Z"
}
```

Both the `type` value and the `vlt_` prefix of the `id` identify this object as a vault.